**My Python `SessionStore` adapter takes a database client in its constructor. For the Agent SDK conformance tests, I just wrap it in a lambda pointing at my shared dev database, right?**

The lambda is right, but the shared database is a problem. In the Python Claude Agent SDK, `run_session_store_conformance` from `claude_agent_sdk.testing` expects a zero-argument factory. The adapter class itself qualifies only when its constructor takes no arguments, so an adapter that needs a pre-configured client has to be built by a lambda.

The suite calls that factory once per contract, and the contracts reuse the same session keys. Every store the factory returns must therefore start with empty storage. Have the lambda provision isolated backing storage on each call, such as a fresh in-memory fake, a unique key prefix, or a new test database.